**How do I know `/web-setup` worked?**

*My coworker got a confirmation prompt when she ran `/web-setup` in Claude Code. I got no prompt at all, only a web page asking me to connect GitHub. Did mine fail?*

Not necessarily. In the usual flow, `/web-setup` connects GitHub for Claude Code cloud sessions by asking you to confirm sending your GitHub CLI (`gh`) token. On success it prints this line and opens claude.ai/code in your browser:

```text
Connected as <your-github-username>
```

If your saved `gh` token renews every few hours, Claude Code v2.1.349 or later skips the prompt and opens a page where you connect GitHub instead. A browser flow also opens when the GitHub CLI isn't installed or isn't authenticated, so check that possibility too.